**A teammate says we should "package it as a Skill." What would that package hold, and how does Claude get at it?** *I've only ever sent plain messages.*

An Agent Skill is an organized folder containing three kinds of material: instructions, scripts, and resources. Together they give Claude a capability beyond what it has without the folder. In the Claude Messages API, Skills reach Claude through the code execution tool, and they run inside that tool's execution environment. In practice, a request names the Skills it wants in the `container` parameter and also includes the code execution tool in `tools`. You can start with a Skill that Anthropic has already built, or upload your team's folder as a custom Skill through the Skills API.